**I assume I have to install the two binary MCP servers before Anthropic's bio-research plugin is usable. Correct?**

No, both are optional. MCP servers are the plugin's integrations with data sources and tools, and the plugin's `start` skill tells Claude to mention two additional ones in its fourth step, "Optional Setup — Binary MCP Servers". One is a genomics platform, written as the placeholder `~~genomics platform`, and the other is a tool database from Harvard MIMS, written as `~~tool database`. They are available as separate installations, and each requires downloading a binary file: `txg-node.mcpb` for the genomics platform and `tooluniverse.mcpb` for the tool database.